**Should I throw on every `max_tokens` stop from the Claude tool runner? It feels safer.**

There's no need when the turn is only text. In the TypeScript SDK's beta tool runner (`client.beta.messages.toolRunner`), a plain answer with no `tool_use` block that stops on `max_tokens` simply ends the loop, and the runner returns the truncated text as the final message. The turn to stop on is one that also holds a tool call, since a cut-off input can still pass schema validation:

```typescript
class TruncatedToolInput extends Error {}

const message = await messageStream.finalMessage();
const hasToolUse = message.content.some((b) => b.type === "tool_use");
if (hasToolUse && message.stop_reason === "max_tokens") {
  throw new TruncatedToolInput("tool input cut off by max_tokens");
}
```

`messageStream` here is one turn from the outer loop over a streaming runner.